The 24-hour grammar cache speeds up structured outputs requests that reuse a schema. On Claude Mythos Preview and models numbered 5.5 or lower, the Claude API compiles a JSON schema into a grammar and stores the result automatically. The 24 hours are measured from the grammar's last use, so each request with that schema restarts the period. While the grammar remains cached, later requests with the same schema are much faster than the one that triggered compilation.